Anthropic Support directly assists the Primary Owners and Owners of a Claude for Education account. Individual users at the university, such as students and faculty, follow one of two other paths: they self-serve with the Claude Help Center at support.claude.com, or they escalate their questions through the university's own support channels.